Before clearing or dropping reasoning from an agent's history, consider where the thinking blocks sit. When Claude thinks only once, its thinking comes at the start of the turn. When it can think again after each tool result, additional blocks lie between those results, and taking one out invalidates more of the cache. The second arrangement is what interleaved thinking produces on supported models such as Claude Opus 5.6.